**I'm just a regular member on my company's Zoom account, not an admin. Can I still build a Team Chat app, or do I have to hand this project to someone else?**

You can still build it if an admin gives you the right role. The Team Chat environment setup guide in the Zoom plugin (in Anthropic's `knowledge-work-plugins` repository) lists two prerequisites: a Zoom account, and either account owner or admin privileges or the "Zoom for developers" role. Since you lack owner and admin rights, ask your admin to turn that role on. The setting is under User Management → Roles → Role Settings → Advanced features, where both the View and Edit checkboxes for "Zoom for developers" need to be enabled.